**Q: The board is signing a financing consent tonight and the corporate-legal written-consent skill stopped on me. How do I get it moving?**

You have hit the gate for a major action combined with a same-day signature. In that situation the skill, from Anthropic's anthropics/claude-for-legal repository, tells Claude to stop, to decline to mark the consent ready to sign, and to draft nothing until you explicitly choose one of two paths. Under path 1, the skill drafts, outside counsel reviews, and signatures follow. It calls this the normal path for a major corporate action. Path 2 applies when outside counsel is already on the deal and has cleared the draft path. You say who reviewed and when, and the skill proceeds with a note that outside counsel has the draft.